# Easily confused names among Claude for Government integrations

Several labels in the Integrations category of the admin portal's **Config** page sound alike or suggest the wrong thing.

**The Microsoft 365 connector and Claude for Microsoft 365.** These are separate. The **Microsoft 365** connector works in Claude Desktop, where it gives members access to the agency's Microsoft 365 content, including SharePoint, OneDrive, Outlook, and Teams. Every member signs in with their own Microsoft account, and the connector is off until an administrator supplies a **Tenant ID** and **Client ID**. Claude for Microsoft 365 is an add-in.

**Connectors and Blocked connectors.** **Connectors** is where administrators define the connectors that let Claude reach agency systems. One definition serves every product that the administrator selects, the setting applies to all products, and none exist by default. **Blocked connectors** is a list under the **Any connector** option of **Member-added connectors**. It is empty by default and blocks connectors in Claude Code.

**Server name and server URL.** In **Blocked connectors**, a **Server name** entry matches whatever name a connector has been given, not the server behind it. Entries by server URL have extra reach, because they also apply to plugins' servers in Claude Desktop 2.16120.0 or later.

**Plugin actions that add skills.** **Let members create skills**, on by default, allows members to create or upload skills of their own in Claude Desktop 1.25927.0 or later and in Claude for Microsoft 365. In Claude Desktop they do so through **Create a plugin** and **Upload plugin**. Despite those names, the two actions add nothing but skills while **Let members add their own plugins** is off. Skills that members already made keep working.